**Q: I figured Prophecy was a brand-new company that appeared just to make a Claude plugin. Is DataGPT its first work in data?**

No, not by Prophecy's account. The company says that since 2017 it has built governed, code-backed data workflows for the world's largest enterprises. It describes DataGPT, its plugin in the Claude marketplace, as bringing that existing engine into the AI tools teams already use. The same themes run through Prophecy's description of the plugin: answers that come with their workflow and code, workflows backed by open code in Git, and business-built work that stays governed.